**Q: Our eDiscovery production is still rolling in. My understanding is that a timeline built now with the litigation-legal /chronology skill will only be partial. Do I have that right?**

You do. The /chronology skill in the litigation-legal plugin, from Anthropic's repository anthropics/claude-for-legal, does not guarantee completeness, on the reasoning that "A chronology is only as good as the sources." Its example is an ongoing eDiscovery production of which only 20% has landed, in which case the chronology reflects just that portion. The skill tells Claude to name the limitation.